**One organization per EFS bucket project, with a 33-day lookback**

A Google Cloud project can hold Enterprise Frontier Safeguards (EFS) buckets for only one organization. When a platform on Claude Models on Google Cloud (Google managed) sets an end customer's bucket on a user profile, that bucket counts as the platform's. If another organization has had EFS buckets in the project in the last 33 days, the platform has the end customer use a separate project. The other organization might be the end customer's own or another platform's. EFS is in beta.